A chaining workflow is a pattern for building applications with Claude in which one large task is broken into smaller, sequential subtasks. The application does not ask Claude to handle everything at once. It splits the work across multiple focused requests, each covering one part of the job. A tool that produces social media videos, for example, might use one Claude request to select a topic, another to research it and a third to write the script.